**Q: I'm pretty new to this stuff. If I sign the contributor agreement for Anthropic's claude-code-playground repo, I can't reuse my own code anywhere else afterward, right?**

That's mistaken. The claude-code-playground Individual Contributor License Agreement (CLA) v2.2 says it "does not change your rights to use your own Contributions for any other purpose." Its stated reason for existing is to clarify the intellectual property license granted with contributions, and for that purpose Anthropic, PBC must have a signed CLA on file from each contributor. The agreement describes itself as protection for you as a contributor as well as for Anthropic, PBC and its users.